**My device is polling Zoom for a token and keeps getting things like `authorization_pending`. Which replies mean wait, and which mean give up?**

The partner-built Zoom plugin's OAuth guide lists four outcomes for polling `POST /oauth/token` in Zoom's Device Authorization Flow. A reply of `authorization_pending` means the user hasn't authorized yet, so keep polling. With `slow_down`, continue but increase the interval between requests. An `expired_token` reply is the one that ends the attempt: restart the flow, which begins with `POST /oauth/devicecode`. Success is a response containing `access_token` and `refresh_token`. In the guide's `axios` example, the error value is read in the `catch` block like this:

```javascript
const errorCode = error.response?.data?.error;
```